The **Claude's access** table in Claude Tag's admin settings shows which connectors apply to a Slack channel. To open it, go to `claude.ai/admin-settings/claude-tag`, choose the **Channels** tab under **Claude's access**, and select the channel, or its workspace if the channel isn't listed. The table also includes access inherited from wider scopes, and its **Inheritance** column names where each bundle, and each item outside a bundle, comes from. An admin checks this table first when Claude reportedly can't reach a connected service. A missing connector can be added to the channel, its workspace, or a bundle that applies there.